# Worked example: replacing a key when an analyst leaves

A reporting tool reads usage data from a Claude for Government organization with an admin API key, a read-only credential that lets a script call the Analytics API or the Compliance API without signing in. The analyst who configured the tool has a copy of the key and is leaving. An Owner wants to stop that key while the tool keeps running.

The departure alone doesn't stop the key. Admin API keys never expire and aren't tied to the person who created them, so the key has to be revoked. Revoking first would interrupt the tool, so the Owner rotates the key in this order:

1. **Create a replacement.** The old key was created with **Usage and cost reports** under **This key can read**, so the new key gets the same choice.
2. **Switch the tool** to the new key.
3. **Confirm that data still arrives.**
4. **Revoke the old key.** In the organization admin portal, the Owner opens **Settings > Admin API keys**, finds the old key by the last characters in its **Key** column, clicks **Revoke** in that row, and clicks **Revoke** again in the dialog.

The revocation is immediate and can't be undone. Any request made with the analyst's copy now returns a 401 error.

The key limit matters during the overlap. An organization can hold up to 50 active keys, whatever they read. This organization had 12, held 13 while both keys were active, and returned to 12 afterward, because revoked keys don't count toward the limit.